A marketer needs campaign numbers for a meeting this afternoon, but a request to the data team would sit in a queue. She has never used a command line and assumes it is only for engineers.

Anthropic's Warp case study reported people like her as an unexpected audience. Marketers and analysts were using Warp's terminal as a way into internal CLIs (command-line tools) and data tools they otherwise couldn't reach, with an agent handling the parts they don't know. Warp marketer Olivia Johnston used Warp's agent with Claude to query internal data directly, getting answers in minutes that previously meant filing a request and waiting. She said, "It can create dashboards and charts for me, then push them up onto our dashboard system so I can share them with everyone else."